An advisor should not be offered an analysis and then have it withdrawn. Extra analytics reads on a client's portfolio depend on two things, an analytics platform and a saved portfolio, and when either is missing Claude is instructed not to mention the reads as options at all. This is the "Only offer what this run can actually deliver" rule in the `/pre-meeting` skill, which Anthropic ships in the Claude for Financial Advisors plugin.